**My agent create call returns a 400 about "tools". I thought I was supposed to list each built-in tool, like `{"type":"bash"}`. Isn't that the format?**

No, and that is the cause of the error. The launch-your-agent skill's troubleshooting list says a 400 mentioning "tools" when you create a Claude Managed Agents agent means the built-in tools were listed individually. It says never to use entries such as `{"type":"bash"}`. The fix is the toolset wrapper, a single entry used in place of the individual ones:

```json
"tools": [{"type": "agent_toolset_20260401"}]
```

If you need to adjust the defaults, the skill says to keep the wrapper and add `configs` overrides to it.